A firmware developer sits down to write the instructions for a model that will look for security holes in his code. What belongs in them?

Anthropic's May 27, 2026 guide "Using LLMs to secure source code," on working with Claude Opus, offers three tips for discovery prompts. First, provide the goal and context: why the scan is happening, what a finding that matters looks like, and what system is scanned. Leave "how to scan for vulnerabilities" to the model, since being overly prescriptive can narrow what it tries. Second, to focus on one vulnerability class, guided by prior CVEs or the codebase's language, describe what it does and where it tends to live. Third, define a structured report with predefined fields, for example rationale, finding, impact and severity, ordered so the reasoning builds on each. Include an escape hatch so the model can exit early for weak findings.